**CloudFormation deploy for EFS storage dies instantly with an `Fn::Select` error**

*I was setting up our S3 bucket for Enterprise Frontier Safeguards and tweaked the deploy command a little. Did I break something?*

Nothing was changed in your account. When the CloudFormation deploy for customer-owned storage in Enterprise Frontier Safeguards (EFS, in beta) stops immediately with an error mentioning `Fn::Select`, the cause is a mismatch between the stack's name and `RoleDigest`. Go back to the **Connect storage** dialog in the Claude Console and run its command exactly as displayed, with no edits.

One case is handled differently. If you were updating a stack that has another name, leave that stack as it is and get in touch with your Anthropic account team.